**I'm substantially reworking an existing recipe in Anthropic's claude-cookbooks repository. I assume the cookbook checklist in the PR form is only for brand-new ones?**

It covers your case too. The Cookbook Checklist in the anthropics/claude-cookbooks pull request template applies to new cookbooks or significant updates to existing ones, so a substantial rework falls under it. The checklist has five items:

- The cookbook has a clear, descriptive title.
- It includes a problem statement or use case description.
- Its code is well-commented and easy to follow.
- It includes expected outputs or results.
- An entry for it has been added to `registry.yaml`.

For the last item, the template says to run `/add-registry <notebook-path>` or to add the entry manually.